An RTMP URL, a stream key and a broadcast URL make up the live stream parameters in the Zoom Video SDK for Windows. These three values map, in that order, to fields named `streamUrl`, `streamKey` and `broadcastUrl`, each declared as `const zchar_t*`. According to the Zoom plugin's Windows API reference in anthropics/knowledge-work-plugins, the struct that carries them is `ZoomVideoSDKLiveStreamParams`. The example assumes `rtmpUrl`, `key` and `broadcast` are the application's own `const zchar_t*` variables.

```cpp
ZoomVideoSDKLiveStreamParams params;
params.streamUrl = rtmpUrl;
params.streamKey = key;
params.broadcastUrl = broadcast;
```